A `413` after uploading a new plugin version to the Claude Enterprise Plugins API means the request body exceeded 200 MB. A `400` can mean the upload broke the requirements shared with plugin creation, or that the manifest's `name` differs from the plugin's: a plugin named `sales-toolkit` needs a manifest that also says `sales-toolkit`. These checks belong to `POST /v1/organizations/plugins/{plugin_id}/versions`, whose body reuses the `files[]` and `release_notes` fields from creating a plugin.